**Q: What does Claude actually send to an MCP server when it uses a tool, and can I fake that from the command line?**

Claude sends a `tools/call` request whose `params` hold the tool's `name` and its `arguments`. You can reproduce it with `curl`. For a Streamable HTTP server in JavaScript on the MCP TypeScript SDK with a `roll_dice` tool, this rolls three 20-sided dice:

```bash
curl -sS -X POST http://localhost:3000/mcp \
  -H 'Content-Type: application/json' \
  -H 'Accept: application/json, text/event-stream' \
  -d '{"jsonrpc":"2.0","id":3,"method":"tools/call","params":{"name":"roll_dice","arguments":{"sides":20,"count":3}}}'
```

The reply is a server-sent event, and its `data` line carries the `content` your handler returned, with your own random numbers:

```text
event: message
data: {"result":{"content":[{"type":"text","text":"Rolled 3d20: [16, 10, 20] total=46"}]},"jsonrpc":"2.0","id":3}
```